**Where should a research-digest product build for the long run?**

After a month of calling Claude through an official OpenAI SDK, the maker of an academic reading digest asks two things. Will this route keep working? And can it read PDF papers and point to the passages behind each claim?

The route is Anthropic's OpenAI SDK compatibility layer. Anthropic intends it to stay fully functional and free of breaking changes, but the reliability and effectiveness of the native Claude API come first. The layer is primarily meant for testing and comparing model capabilities.

For the second question, the answer is the native Claude API. It gives the best experience and the full feature set, including PDF processing, citations, thinking, and prompt caching. Because the digest depends on PDFs and cited passages, the developer should build those features on the native API and keep the OpenAI SDK route for model comparisons.